**Minimum settings file for `cma-sandboxes`?**

The Helm chart for Claude Managed Agents sandboxes on Kubernetes needs three settings from you, in one YAML file such as `cma-values.yaml`:

- `platform`: `gke` for GKE with the Agent Sandbox add-on, `eks`, or `generic` for any other cluster with the upstream controller.
- `egress.cmaServer`: where the Claude Managed Agents (CMA) server is.
- `egress.clusterCIDRs`, or `egress.clusterIsPrivate: true` in its place. The list names the cluster's API endpoint and any range of yours outside the private ranges, so that sandboxes are kept off them.

This file suits a GKE cluster against `api.anthropic.com`:

```yaml
platform: gke
egress:
  clusterCIDRs:
    - 203.0.113.10/32        # the cluster's API endpoint
  cmaServer:
    public: true
```

Helm refuses a missing `platform`, and refuses an empty `egress.clusterCIDRs` unless `egress.clusterIsPrivate` is `true`.